**Q: My plan is to apply `anthropic_beta_external_storage` in the Anthropic Terraform provider first, then sort out the bucket and its permissions afterwards and activate it. That order works, right?**

No, the order has to be reversed. `anthropic_beta_external_storage` is a bucket in your own cloud account that Anthropic writes inference data to, and creating the storage also activates it. The bucket itself and Anthropic's access to it therefore need to be set up before Terraform creates the resource. One more prerequisite comes ahead of both: Anthropic has to enable External Storage for your organization before the resource can be used at all. The resource arrived in version 0.2.0 of the provider, dated 2026-12-15.